A travel startup's agent recommends restaurants and events, and Elena has been asked to display its search settings in the operator dashboard: which sites are listed as allowed or blocked, and what location is attached to the searches.

Managed Agents reports these on the `web_search` tool config. The Claude API's beta Create Agent endpoint (`POST /v1/agents`, sent with `anthropic-beta: managed-agents-2026-04-01`) returns an agent whose `agent_toolset_20260401` toolset lists tool settings in `configs`. The `web_search` entry has `enabled` and `permission_policy`, like the other built-in tools, plus three optional fields. `allowed_domains` and `blocked_domains` are arrays of strings, and `user_location` is a `BetaManagedAgentsUserLocation` or null. Elena's dashboard should handle both a missing and a null `user_location`.

```bash
jq '.tools[] | select(.type == "agent_toolset_20260401")
    | .configs[] | select(.name == "web_search")' agent.json
```